**Q: I'm on the Free plan. I assume the Apple Watch version of Claude is only for paying subscribers, right?**

No, Free is included. Anthropic makes Claude for Apple Watch available on all plans, and it lists them by name: Free, Pro, Max, Ultra, Team, and Enterprise. The limits it mentions concern organizations. Claude for Apple Watch isn't available to some organizations, and those that have enabled HIPAA are among them. HIPAA-enabled organizations are given as one included case, so other organizations can be excluded too. There is also a separate condition for Enterprise, where the feature was off by default at launch and an owner can turn it on.